To reach the form where a Claude API secret gets its name and settings, begin at the Claude Console with an existing login or a newly created account. Go to the API keys page at `platform.claude.com/keys/api-keys` and press **Create key**. One detour is possible: a first screen listing other ways to connect, which you pass by clicking **Somewhere else**. What comes out of the completed form is a Developer API key.